"Earliest removal" is a term from SEP-2596 (created 2026-04-17, Final), the lifecycle and deprecation policy for Model Context Protocol (MCP) specification features. For a Deprecated feature, it is the first specification revision released as Current on or after the feature's minimum deprecation window elapses. That window is the number of months the feature must stay Deprecated. The term marks eligibility only. Removal is carried out at the Core Maintainers' discretion, and a feature may stay Deprecated much longer than its minimum window.